**How can I map sandbox containers back to session IDs on a self-hosted Claude Managed Agents Docker Compose stack?**

Filter on the sandbox label and print the session label:

```bash
docker ps --filter label=cma-server.sandbox --format '{{.Label "cma-server.session"}}'
```

The output is the ID of the session behind each container. It's useful when the stack's 10 workers are all taken and you need to decide which sessions to archive.

Don't expect to see a stalled session there. A session still waiting for a worker hasn't been given a container yet, so its ID is absent from the list.